One key, one job: that was the plan at a publishing house whose children's imprint and audiobook arm are separate child organizations on Claude Platform. A parent-organization Compliance Access Key does not collapse the verification into a single run, though. Each organization has its own Access Transparency transparency log (beta), with an origin string tied to that organization's UUID.

With a parent-organization key, run one copy of Anthropic's verifier `axt-verify` for each child organization. Every copy gets its own `--org` value and its own `--state` file, where it saves its verified checkpoint and progress.

```bash
export ANTHROPIC_COMPLIANCE_ACCESS_KEY="<your Compliance Access Key>"

axt-verify --org <imprint UUID> \
  --state /var/lib/axt-verify/<imprint UUID>.state run

axt-verify --org <audiobook UUID> \
  --state /var/lib/axt-verify/<audiobook UUID>.state run
```

Both UUIDs come from the Claude Console, not from the Compliance API responses being verified.